**Controlling Claude in Slack channels from your own systems**

Suppose a company approves Slack channels one at a time and wants Claude switched on in each channel as its workflow approves it. The same company may also want its software to switch Claude off in a channel, choose the channel's model, write its instructions, or check the settings in effect. The tool for all of these jobs is the Claude Tag API. Using it requires a Claude Enterprise plan, and the API has beta status.